"Give AI the context and goals it needs" is a part of AI Fluency for Scientists (beta) on Claude Academy. It starts from the observation that AIs tend to answer generically unless they have context about your work. It shows what an AI needs to know to be helpful and how to make that context persist between sessions. The result is an AI that already knows your research, methods and goals, plus five experiments to try with it.